The Validity Engage plugin for Claude gets its data directly from Validity's APIs, the programming interfaces through which software requests data from Validity. What it pulls is then surfaced in Claude. The data covers Inbox placement, Deliverability, and Competitor Intelligence & Inspiration. The plugin is read-only, and using it requires an authenticated Validity account.